**Q: Several people post into the same Managed Agents session in our app. Why is `user.id` missing from some of the turn spans?**

The Claude API puts `user.id` on an `anthropic.session.turn` OpenTelemetry span only if all of the turn's messages have the same one. A turn is the agent's work on a session thread for one trigger, and it can read several messages. When those messages have different user IDs, the turn's span has no `user.id`. The effect extends below the turn too: after a message with a different ID, the spans under the turn don't have `user.id` either. A query that filters spans by `user.id` will skip those turns.